**Q: I'm adding our IAM role to a second access bundle in Claude Tag and the dialog says "This role is already connected in the bundle". Is something broken?**

Nothing is broken. Claude Tag allows each AWS IAM role exactly one connection, and that connection lives in a single access bundle, the grouping that decides where the role applies. The message appears when you use **Connect an AWS role** (in the **Cloud roles** section of the **Federated agent access** page, under **Claude Tag** in admin settings) for a role that already has its connection. To see where it lives, find the role in the **Cloud roles** table and read the **Access bundle** column. Apply that bundle where you need the role instead of creating a second connection.